A tool call may not be finished at the moment the Claude API compacts a conversation at its token threshold (beta threshold compaction). This happens with async tools, where one call can report through more than one `tool_result` block. To decide whether a call was still in progress, gather its results that come ahead of the `compaction` block and read the most recent one, since that result decides the matter. If it shows `status: "running"`, the call is running at the block.